**Q: A colleague keeps mentioning Claude Science. What is it, and would it help with our genomics analyses?**

Claude Science is Anthropic's product designed for scientific discovery across research, publication and analysis. Anthropic says it works through research like a skilled biologist, running analysis and tracing every step. Genomics is one of the uses Anthropic describes: genomic data can be processed with validated bioinformatics pipelines through Claude Science. According to Anthropic, Claude connects to 10x Genomics and Benchling, then delivers annotated, reproducible reports. Those reports can be shared with cross-functional teams without needing to provide complex code.